# Planning an upgrade of self-hosted Claude Managed Agents

Self-hosted Claude Managed Agents is available on request: you ask your Anthropic account team for access. Once a deployment is running on Kubernetes or Docker Compose, its upgrades follow a standard procedure, but certain setups add work to it.

Two default rules govern that extra work, unless the instructions for a particular case say otherwise. The first concerns timing: finish the work while the old release is still running. The second concerns location: change settings only in the files that belong to the new release.

A separate database role for migrations shows how the location rule applies. When one role runs migrations and another role serves requests, the servers need privileges on any new tables before they can start. At every upgrade, you name the servers' role in a setting. On Kubernetes, that setting is `migrate.grantTo` in the server values file. On Docker Compose, it is `store.migrate_grant_to` in `compose.config.yaml`. In both cases, the edit goes into the new release's copy.

Agent identity on Docker Compose follows the same pattern. The `agent-identity` directory holds the key that signs agent tokens, and each upgrade requires copying it to the new Compose directory. Use `cp -a`, with `sudo` if root owns the directory. Afterward, make your `volumes:` edit again in the new `docker-compose.yml`.

The timing rule matters most for Kubernetes upgrades from 0.16.0 or earlier. Such an upgrade can permanently delete the `/workspace` volumes of sessions that were deleted or lost in a restore. Any files that you want from those volumes must be copied out with your own Kubernetes tools before the old release stops.